An architecture firm is wiring an agent into its drawing-checklist tool, and the developer wants a starting list of the live updates worth handling before designing the screen.

A typical TypeScript handler for Claude Managed Agents reads `client.beta.sessions.events.stream(session.id)` and switches on `event.type` for six types:

- `agent.message` holds the agent's words. Print `block.text` for each block in `event.content` whose type is `text`.
- `agent.custom_tool_use` is a call to one of the firm's own tools. It has `event.name`, `event.input` and `evaluated_permission`, which decides whether the tool is run.
- `agent.tool_use` and `agent.mcp_tool_use` need a `user.tool_confirmation` reply when `evaluated_permission` is `"ask"`.
- `session.status_idle` ends the turn unless `event.stop_reason.type` is `requires_action`, which means the session is waiting on the client.
- `session.status_terminated` ends the loop.

A stream can also fail or close before the turn is over, so the handler reconnects until it reads one of those turn-ending statuses.